**Reporting from an action handler**

A handler for a one-click Action in the Claude Agent SDK email-agent demo can report in three ways. To place text in the chat, it calls `addUserMessage`, `addAssistantMessage` or `addSystemMessage`. To raise a notification, it calls `notify`, with priority `"low"`, `"normal"` or `"high"` and type `"info"`, `"success"`, `"warning"` or `"error"`, both optional. To log, it calls `log` at level `"info"`, `"warn"` or `"error"`; the log level is spelled `"warn"`, the notification type `"warning"`. The TypeScript `ActionContext` supplies these methods.

```typescript
context.addAssistantMessage("Reminder sent to ACME Corp.");
context.notify("Invoice overdue", { priority: "high", type: "warning" });
context.log("No newsletters matched", "warn");
```